# Self-test: four scenarios on the Message Batches API

The Message Batches API accepts many Messages requests at once and processes them asynchronously. Answer each scenario before reading the solution.

**1. A developer copies a chat request that sets `stream` into a batch. Is that supported?**

It is not. `stream` belongs to a short list of parameters that batches exclude, together with `speed`, `fallbacks`, `server_timeout_minutes` and `max_tokens: 0`. Async tools are not available in batches either. Nearly all other Messages API features carry over, including most betas.

**2. A batch asks Claude Sonnet 5.6 for 200,000 output tokens and sends the `output-300k-2026-03-24` beta header. No error has appeared so far. Is the request safe?**

No. That header enables extended output (beta), which raises the batch `max_tokens` cap from 128,000 to 300,000 on models with a batches ceiling in the output limits table. On Claude Sonnet 5.6 and Claude Opus 5.6, anything above 128,000 output tokens fails regardless of the header, and the error might stay hidden until the batch ends.

**3. The developer spots that mistake while the batch is still processing. Can the model be changed in place?**

A batch is fixed once submitted. The remedy is to cancel it and submit a new batch with the change, allowing for the fact that cancellation might lag.

**4. A batch finished processing 20 hours after it was created. Does the download period last 29 days from that finish?**

It does not. The 29 days are counted from `created_at`, the creation time, and `ended_at` plays no part. Those 20 hours are already spent, and after day 29 the results cannot be downloaded.